**What does my Claude Desktop status line script receive? If `cost` is missing, should I print $0.00?**

No, a missing `cost` means there is no estimate, not 0. In Claude Desktop on 3P, the `sessionStatusLine` program (since 4.4212.0) reads one JSON line from standard input:

```json
{"session_id": "…", "model": {"id": "…", "display_name": "…"}, "cost": {"total_cost_usd": 1.24}}
```

Fields with no value are left out, so your script has to handle absent ones. The `cost` field holds only the session's estimated cost in USD, is provided while `inferenceModelPricingEnabled` is on, and is for display only. Do not build a file path from any of these values.